**How do I know my GitHub token works? The status sometimes says `pending`.**

*Hi all, I set up the remote GitHub MCP server in the Claude Agent SDK with a personal access token, and I'm printing the server list from the init message. Does `pending` mean the token is bad?*

Not by itself. In the `mcp_servers` list of the system init message, a `status` of `connected` for the GitHub server confirms that the token works. The status can read `pending` instead when Claude Code has a cached tool list for the server.

A server that needs authorization can also still show `pending` when the init message is emitted, so poll `mcpServerStatus()` (TypeScript) or `get_mcp_status()` (Python) to confirm. A status of `failed` or `needs-auth` is the one to investigate before trusting the result.